A packaging line stops at two in the afternoon, and the operations manager wants two things: help finding the cause now, and an account of it in front of her at tomorrow's morning meeting.

The Claude for Manufacturing plugin, in Anthropic's anthropics/claude-plugins-official GitHub repository, covers both with one skill, `breakdown-to-next-report`. It is the plugin's Chain 4, and it links two other skills in order: `breakdown-diagnosis`, then `daily-production-report`. The first works out the likely causes of the machine going down. The second takes the diagnosis and the downtime that resulted and places them in the next morning's production report, in its downtime log and its exceptions. The manager therefore reads the stoppage and its diagnosis in the same report. The plugin's README describes the plugin as a reference implementation, not actively maintained, and provided as is.